# How to run your first two weeks as a Claude Code champion

A champion is the teammate who shares Claude Code discoveries and answers colleagues' questions in public. These steps follow the first half of the thirty-day playbook in the Claude Code champion kit. The plan is loose, so adjust it to suit your team.

**Week 1**

1. Create a `#claude-code` channel. A recurring thread inside an existing channel works too. Allow about five minutes.
2. Pin the link to the Claude Code Quickstart, along with one strong example.
3. Post two or three examples from your own work and include the prompts you used.

The week has worked if a few colleagues react or reply and at least one question gets asked in the channel.

**Week 2**

1. Open the weekly show-and-tell thread. On Friday, post: "What did Claude help you with this week?" Nobody needs to prepare, make slides or attend a meeting, since a screenshot with a short description is a sufficient reply. Repeating the post costs about two minutes each week.
2. Answer every question in public, where each answer helps everyone who is watching.
3. Share one custom skill or one snippet from `CLAUDE.md`, the file that holds your team's conventions and test commands.

A skill is a reusable workflow saved as a Markdown file at this path:

```
.claude/skills/<name>/SKILL.md
```

One example is a `/ship` skill that runs tests and lint before committing. Post the file with a one-line description. Colleagues can adopt it immediately because it is plain Markdown, and sharing takes about five minutes per skill.

You will know Week 2 landed when someone other than you posts an example of their own.